`#auto_paging_each`, `#next_page?` and `#next_page` make up the Anthropic Ruby SDK's tools for the paginated list methods of the Claude API. The first is an iterator that retrieves additional pages whenever they're needed, sparing you manual requests. The other two are used together when you want more granular control over pages.

```ruby
anthropic = Anthropic::Client.new
page = anthropic.messages.batches.list(limit: 20)

page.auto_paging_each do |batch|
  puts(batch.id)
end
```